Staff at a language school see `lesson-fmt-b2` as the label of an uploaded set of lesson-planning instructions, and nobody set that label in the upload code. The developer wants to know where it came from and how to choose a friendlier one.

When a custom skill for Claude Managed Agents (beta, header `managed-agents-2026-04-01`) is created through the Skills API, the `display_name` field is optional. If it is left out, the display name is taken from the `name` field in `SKILL.md`, the file that every custom skill directory contains. That explains the terse label.

Passing an explicit `display_name` at creation, such as "Lesson formatting for level B2", sets a readable one. It can run to 255 characters and does not have to be unique within the workspace. The field is spelled `displayName` in Java and PHP, and `DisplayName` in C# and Go.